`server/discover` serves as a backward-compatibility probe on the stdio transport of the Model Context Protocol (MCP), specification version 2026-07-28. Modern servers work with per-request `_meta`, while legacy servers use the `initialize` handshake. A client that supports both kinds SHOULD send `server/discover` first when it connects over stdio. The reason is that stdio has no per-request HTTP status code that could drive the fallback from one style to the other.